**Questions and answers about `/build-dashboard` requests and limits**

The `/build-dashboard` command belongs to the data plugin in Anthropic's knowledge-work-plugins repository and builds interactive HTML dashboards.

*What kinds of request does the skill illustrate?*
It gives three. One asks for a monthly sales dashboard whose data is in an orders table. Another supplies support-ticket data as pasted CSV. The third asks for a template executive dashboard for a SaaS company, covering MRR, churn, new customers and NPS, and uses sample data.

*How many points can a chart carry?*
The chart performance guidelines differ by chart type. Scatter plots are capped at 1,000 points, with sampling for larger datasets. Bar charts stay under 50 categories. Line charts stay under 500 data points per series, with downsampling if needed.

*How long can a data table be?*
The skill limits tables to 100-200 visible rows. Any table with more rows gets pagination.

*What changes when a dashboard has many charts?*
Animations should be disabled, which is done by setting `animation: false` in the Chart.js options.

*Can the appearance be changed?*
Yes. A user who wants the dashboard to match a brand can request a specific color scheme. Asking for "presentation mode" or "dark mode" produces different styling.